**Q: Was Claude Code the first AI coding tool Optiver's engineers tried?**

It wasn't. Engineers at the trading firm Optiver had been using AI coding tools for 2 years before what Anthropic's case study calls a step change in late 2025. The firm already had coding agents, and the difference it reported was in how Claude Code was taken up. Pat Cooney, Optiver's Head of Platform Engineering, said: "Claude Code was an adoption moment that we hadn't seen before, even with the existing coding agents that we had."